# Worked Example: Desktop Alerts for Claude Code on Ubuntu

Priya uses Claude Code on an Ubuntu desktop and keeps checking the terminal to see whether Claude is waiting for her. A hook, which is a shell command Claude Code runs on a lifecycle event, can alert her instead. The relevant event is `Notification`, fired when Claude is waiting for input or permission.

She begins by trying the Linux notification command by itself:

```bash
notify-send 'Claude Code' 'test'
```

The shell reports that the command is not found, so she installs `libnotify-bin`, the package for Debian and Ubuntu. Other distributions have their own equivalent. On the second try, the notification appears.

Her `~/.claude/settings.json` already has a `hooks` key containing a `PostToolUse` event. She leaves that object in place and adds `Notification` beside `PostToolUse` within it, since all event names share one `hooks` object. The key she adds is:

```json
"Notification": [
  {
    "matcher": "",
    "hooks": [
      {
        "type": "command",
        "command": "notify-send 'Claude Code' 'Claude Code needs your attention'"
      }
    ]
  }
]
```

With an empty `matcher`, the hook runs for every notification type. Priya later decides she wants alerts only for approval requests, so she sets the matcher to one notification type, `permission_prompt`, and the hook then fires only on that event.

The following week she runs Claude Code over SSH on a headless build server, copies the same hook there, and sees no alerts. The cause is the environment: `notify-send` needs a desktop notification daemon, which headless servers, SSH sessions, and most containers do not have.